**Out-of-band path (On-Call Kit)**

The out-of-band path is a human-owned note in the ONCALL.md template of Anthropic's On-Call Kit. It states where the team coordinates when Slack itself is down. The template's example is the pager's own incident notes plus a video-call bridge. It says plainly that "Claude can't help here", and that the line exists so the team decides this before an outage, not during one.